On a spare laptop, a grant-application helper ran well with a single process doing all the agent's shell and file work. Its author now wants to open it to a few hundred nonprofits and wonders whether a bigger machine is all it takes.

That single process, started with `ant beta:worker poll`, is the local-experiment worker for a self-hosted Claude Managed Agents server. It holds the environment key, which is valid for every session in the environment, and it runs every session's tools in one process. It should be used for nothing else.

For anything beyond a local experiment, someone who runs their own workers starts one container for each session, for example from a spawn script, and runs `ant beta:worker run` inside it. Each container receives its work item's secret, which the server accepts for that session only, in place of `ANTHROPIC_ENVIRONMENT_KEY`.